**Blocking sublabels and finding their identifiers**

Content with a sublabel stays readable to Claude when only its parent label is listed, because the local Microsoft 365 connector in Claude Desktop blocks a sublabel only if that sublabel has its own entry. Each Microsoft Purview sensitivity label, parent or sublabel, is entered by GUID rather than by name. The `Get-Label` command in Security & Compliance PowerShell prints display names and names beside those GUIDs:

```powershell
Get-Label | Format-Table DisplayName, Name, Guid
```